# Troubleshooting: a Claude API organization invite returns 400

**Symptom.** A call to `POST /v1/organizations/invites`, which invites a user to an organization by email, comes back with HTTP status 400.

**First check.** Look at `error.details.error_code` in the response body. All of the endpoint's specific codes share status 400, apart from `sandbox_egress_restricted`, which uses 403, so the status alone does not identify the cause. The endpoint can also return the general HTTP errors of the Claude API.

**`already_member`.** The email address belongs to someone who is already a user in the organization. The error message names that user.

**`invite_already_exists`.** An invite for the same address is still pending, and the message names it.

**`cannot_invite_emails_with_unverified_domains`.** The address's domain is missing from the verified domains of the organization's parent organization. Compare the part after the `@` with those verified domains.

**`email_domain_not_allowed`.** The organization limits invites to an allowed list of email domains, and the address's domain is not on it. An empty list produces the same error, so check whether the list has any entries when every address fails this way.

**`org_member_limit_exceeded`.** The organization has reached the member limit that Anthropic set for it. A count of current members can look lower than the limit while this error appears, because pending invites count toward the limit too.

The two domain codes are easy to confuse. One concerns verification at the parent organization, and the other concerns the inviting organization's own allowed list.